Retained prompts and responses can be kept in a Cloud Storage bucket within your own project when you serve Claude to your customers through Claude models on Google Cloud (Google managed). In this arrangement your company is the "platform" and the customers it serves are "end customers." The feature that stores the retained data this way is Enterprise Frontier Safeguards (EFS). Google Cloud labels it Preview, which is Google's word for the beta status that EFS currently has.